**Q: I've got `-32603 Call handle error` from the Zoom MCP server. My guess is that I left out a required argument. Is that plausible?**

Yes. The MCP error reference in the partner-built Zoom plugin for Claude (anthropics/knowledge-work-plugins, `zoom-mcp` skill) lists a missing required parameter as a cause of `-32603` with the message `Call handle error`. It gives one other possible cause, a server-side call handling failure, so the error does not prove that your arguments are at fault. The recommended fix is to re-check the required arguments against the tool's live schema and then retry the call.